"Probably fine" is how a microbiology student has labeled most items on his list of project premises, and his advisor wants numbers. Phase 3 of the Risk Assessment and Assumption Analysis skill in Anthropic's Bio-Research plugin builds an Assumption Analysis Table, in which Claude is to help the user give each assumption two scores. Time to Test is measured in months and records how long before the user will know whether the assumption is valid. Risk Level runs from 1 to 5:

- 1: very likely to be true or work (>90% confidence)
- 2: likely (70-90%)
- 3: uncertain (40-70%)
- 4: unlikely (10-40%)
- 5: very unlikely (<10%)

If the student is about 50% confident that gene editing will work in his system, that assumption scores 3.